A person whose delegated smart reports access was removed in Claude Enterprise may still be listed in the group that granted their permission. Removal through **Manage access** clears the group membership only in one case: when nothing but the automatically created delegate role uses that group. In any other case, the cleanup is a manual step done in **Organization settings > Groups**. The group in question, like the automatic role assigned to it, is named **Smart Reports delegates**.